A QA tester at a meal-delivery startup reports that the support chat in the Android app opens, yet the code meant to react to what happens in the session never runs. The developer she pings wants a likely culprit.

Since the app uses the Zoom Contact Center Android SDK, the relevant entry is "Events Not Firing" in the Android troubleshooting guide of the Zoom plugin, a partner-built Claude plugin in the anthropics/knowledge-work-plugins repository. A listener is the code registered to receive SDK events. According to the guide, events fail to fire when the listener was attached after the service launched, or when it was removed early.

Its fix is about order: add listeners before calling `fetchUI`. The developer moves listener registration ahead of the `fetchUI` call and, given the second cause, also checks that nothing removes the listener too soon.